**Choosing the start time for each remote session poll**

*My usual pattern is to save the highest `updated_at` I saw and resume from there. Fine for Compliance API remote sessions?*

No, that cursor can lose activity. On `GET /v1/compliance/apps/sessions/remote` (Claude Enterprise) with `order_by=updated_at`, the timestamp can lag behind real activity, by 1 hour or more during a long turn. One session's time may also be stored after a later time from another session.

Record the moment each run starts. For the next poll, set `updated_at.gte` to roughly 2 hours before the start of the most recent completed run. A run only counts as completed when `next_page` has come back `null` and you've fetched the transcripts. Your initial full listing in the default order counts as a run. If the last completed run began at 10:00, poll from about 08:00.